A veterinary-records app drafts visit summaries, and its developer wrote a helper that glues a different cloud-specific prefix onto the model name for every hosting platform. For Claude Fable 5.2, that helper is more complicated than it needs to be, because only one platform has a distinct ID.

```text
Amazon Bedrock (bedrock-runtime):  global.anthropic.claude-fable-5-2
All other platforms:               claude-fable-5-2
```

The plain string `claude-fable-5-2` identifies the model on the Claude API, on Microsoft Foundry, on Claude Platform on AWS, and on Claude Models on Google Cloud in both its Google managed and Anthropic managed forms. Two of the platforms involve Amazon, so the check must be specific: Claude Platform on AWS takes the plain ID, while Amazon Bedrock (bedrock-runtime) takes `global.anthropic.claude-fable-5-2`. One default value and one Bedrock exception replace the whole helper.